Every eval of a Claude-powered application consists of three parts:

1. A set of input examples.
2. A way to run the app against each input.
3. A way to grade each output.

This is the definition that the `claude-api` skill's `/claude-api build-eval` command works from when it builds an eval to measure whether an app is working.